**Should tracerProvider move inside `traces` too? (Anthropic TypeScript SDK)**

*I noticed `contentMode` lives in a `traces` object within the Anthropic client's `openTelemetry` option. For tidiness I'd like to put my tracer provider in there beside it, since it's obviously trace-related. Is that the right shape?*

It isn't. The two keys belong at different depths. `tracerProvider`, which holds your OpenTelemetry provider, is a direct property of `openTelemetry` and a sibling of `traces`. `contentMode` is the key that goes one level lower, inside `traces`.

```typescript
const client = new Anthropic({
  openTelemetry: {
    tracerProvider: provider,
    traces: { contentMode: "content" },
  },
});
```

Written as paths, they are `openTelemetry.tracerProvider` and `openTelemetry.traces.contentMode`. The variable `provider` is the `TracerProvider` instance that your application built before constructing the client.